**`aws_region=` and the Bedrock region lookup order**

`aws_region=` is the first place `AnthropicBedrock` and `AsyncAnthropicBedrock` look for an AWS region in version 1 of the Anthropic Python SDK. The complete order is:

1. the `aws_region=` argument
2. the `AWS_REGION` / `AWS_DEFAULT_REGION` environment variables
3. the boto3 session configuration for the given `aws_profile`

The third step is new: `0.x` ignored the profile argument when looking up the region. If all three come up empty, the constructor raises a `ValueError`.

```python
client = AnthropicBedrock(aws_region="us-east-1")
```